**Comparing Claude options on Bedrock for the `jp` and `au` prefixes. Are the two lists identical?**

They overlap, and `au` is the longer list. On Amazon Bedrock, Anthropic's table lists the `jp` routing prefix for eight models: Claude Opus 5.5, Opus 4.8, Opus 4.7, Sonnet 5.5, Sonnet 4.6, the deprecated Sonnet 4.5, Haiku 5.5 and Haiku 4.5. Those eight take all five prefixes (`global`, `us`, `eu`, `jp`, `au`).

The `au` prefix covers the same eight and adds three: Claude Opus 5, Opus 4.6 and Sonnet 5. For example, `au.anthropic.claude-opus-5` is a listed combination, while Claude Opus 5 has no `jp` entry. AWS adds prefixes over time, so its Anthropic model cards may show a different picture.